A 409 from `quickdesign spy add` means the Facebook page is already indexed in QuickDesign's Spy Brands competitor ad library, for example under a different name or spelling than the user asked for. The response includes the existing `brandId`, and the CLI shows it in stderr. The QuickDesign skill tells Claude not to force the add in this case. Claude is to switch straight to the existing ID and not prompt the user again.